`output_config.effort` on a `role: "system"` message with empty `content` gets looser placement in the Claude Messages API than a system message with content. This effort-only message, part of the beta per-message effort capability, can follow any turn, though it goes after everything already sent. The exception is adjacency: consecutive `system` messages are judged together. Next to one with `text`, `tool_addition`, or `tool_removal` blocks, it follows the content rule: come immediately after a `user` turn (or an `assistant` turn ending in a server tool result), then end `messages` or precede an `assistant` turn.